Which agent version was involved in last week's scheduled attempt, and what time was it meant for? Claude Managed Agents (beta) keeps the first answer in `agent.version`, beside `agent.id`, and the second in `trigger_context`, for example `{"type": "schedule", "scheduled_at": "2026-05-09T00:00:00Z"}`. The same record gives the parent `deployment_id`, a `created_at` timestamp, the `session_id`, an `error`, and its own `id` such as `drun_01abc124`. Its `type` is `"deployment_run"`, the object a scheduled deployment generates per trigger attempt.